Some `claude_code.tool` spans lack captured output even with `OTEL_LOG_TOOL_CONTENT=1` set, and Claude Code's beta tracing has several reasons for that. The call may have raised an error, since only successful returns are recorded. The tool may fall outside Read, Edit, Write, Bash, WebFetch, WebSearch and MCP tools. A Read may have returned an image, a PDF or other non-text. Claude Code may have backgrounded a WebFetch or WebSearch call to let a waiting message reach Claude, and the result arriving afterward is skipped too. Each case produces no `tool.output` event.